Which effort level matches an old thinking budget? For Claude Sonnet 5.6 there is no conversion rule, and the answer comes from testing: run `medium` first, then compare one or two other levels. An application that showed thinking text on Claude Sonnet 4.6, Sonnet 4.5, Sonnet 4 or Haiku 4.5 keeps it by requesting summaries through `display: "summarized"`. In Messages API terms, the former `budget_tokens` value gives way to `thinking: {"type": "adaptive"}` combined with an effort level in `output_config`.